A strong coding model is also a strong general agent, Anthropic argued in its April 2026 article on agent harness design, because code is a general way for Claude to orchestrate actions. When Claude writes its tool calls and their connecting logic as code, it chooses what gets filtered, passed through or piped onward, and nothing but the code's output enters the context window. Orchestration thus shifts to the model from the harness, the software that surrounds it. What enables this is a code execution tool, for example a language-specific REPL or a bash tool.